A Cowork user who wants Claude to run a Microsoft 365 connector tool without asking first may find that Always allow can't be chosen. In Cowork that choice depends on an organization-level switch, and it's available only when the switch is on. The setting that the organization needs to turn on is named Allow "Always allow" for connector tools.